**Synced, not routed (Claude for Government)**

Synced, not routed is a list in the **Provisioning rules (SCIM)** section of the Identity and access page in Claude for Government. It shows directory entries that are not yet linked to an account. A new person on this list can sign in once a sign-in rule covers them or a provisioning rule places them. Sign-in rules run at each sign-in, while provisioning rules match on synced directory groups. Someone on the list who already has an account keeps signing in.